**Example: filling in the policies when a customer builds its own EFS storage**

Suppose a platform serves Claude to Example Co through Amazon Bedrock, plans to create Example Co's Bedrock project in `us-east-1`, and Example Co will hold the storage for Enterprise Frontier Safeguards (EFS). Example Co then works through AWS's bucket and key instructions and places its S3 bucket and KMS key in `us-east-1` to match the project. Both policies must name the platform's AWS account ID, even though Example Co owns the resources. The setting that carries this ID is `aws:SourceAccount`, and the same rules apply when the platform is the holder.